Setting `safeguards_storage` to `{"type": "internal"}` in an Admin API workspace update ends that workspace's participation in Enterprise Frontier Safeguards (EFS, in beta). Once the change takes effect, the workspace's new Sealed Safety Data is sent to Anthropic-managed storage. The exception is a workspace that returns to Legacy Zero Data Retention (Legacy ZDR). A second field, `transcripts_storage`, matters for other files: when it and `safeguards_storage` are both `internal`, the customer-owned bucket gets no further Transcripts or Safety Case files from that workspace.